# A gateway cap that gzip won't solve

The shared API gateway at a telecom operator caps request bodies at 10 MB. A developer whose service vets Claude prompts and uploads hopes compression will squeeze documents under that cap once file bytes start arriving.

Inference hooks (Claude Enterprise only) don't compress requests. A frame, meaning any request Anthropic sends to the AI security server, never exceeds 64 MiB. Before an Owner turns on **Send file content** for file checks (beta), one of two things has to happen:

1. The server, with the gateway in front of it, accepts bodies up to 64 MiB.
2. An Owner lowers **Largest file size (MB)** until file frames stay under what the server accepts, allowing for a frame being about a third larger than its file.

The second route affects file frames only. Prompt frames, which carry conversation transcripts, get no smaller.